Users answering an MCP elicitation request (a tool asking them for information on demand) once had to enter obvious values manually, even values the server already knew. The cause was that defaults existed only for BooleanSchema, leaving servers unable to pre-fill a text input, a number or an enum selection. Removing that extra user overhead was the motivation for SEP-1034, a Model Context Protocol proposal dated 2025-07-22 that reached Final status and adds default support to those primitive types.